**Claude LTI and Claude for Education: who answers questions**

The Claude LTI is the integration that connects Claude for Education to the Canvas Learning Management System. Anthropic encourages anyone with questions about it to contact their university's administrator or administrators. The same contact applies to questions about a person's Claude for Education plan account.